When you decode an Azure managed identity's v2.0 Entra token to prepare a Claude API federation rule, each value maps to a claim:

* The URL `https://login.microsoftonline.com/<TENANT_ID>/v2.0` is `iss`.
* The identity's object ID occurs twice, in `sub` and `oid`.
* The identity's client ID is `azp`.
* The `<APP_ID>` of the app registration representing the Claude API audience is `aud`.
* The tenant ID is `tid`.
* The string `2.0` is `ver`.
* A number such as `1775527120` is `exp`.